**Someone changed a developer's Claude Code spending cap and we'd like to know when. Does the Compliance API log that?**

It does, through three activity types in the `GET /v1/compliance/activities` feed. When the amount of a per-member Claude Code spend limit changes, the feed records `workspace_member_spend_limit_updated`. When a Claude Code spend limit is created or deleted, it records `workspace_member_spend_limit_created` or `workspace_member_spend_limit_deleted`. Those two cover both per-member limits and the workspace-default limit.

To see all three kinds of change, pass them in the `activity_types[]` filter:

```
GET /v1/compliance/activities?activity_types[]=workspace_member_spend_limit_created&activity_types[]=workspace_member_spend_limit_updated&activity_types[]=workspace_member_spend_limit_deleted
```

Workspace-level API spend limits are logged under separate activity types that begin with `workspace_spend_limit_`.